A platform engineer is asked where the company's AI agents should be defined so that colleagues can inspect and improve them. Brandon Fuller, CTO of the legal document delivery company ABC Legal, settled this question when his company first deployed Claude Managed Agents: he had the team define every agent as code. Fuller believes that code is the natural form for an agent to take. In Anthropic's August 2026 customer story he explains that "an agent is really just structured text, a prompt plus configuration, and anything that is text can live in a repository where the whole company can see it, review it, and improve it." In practice, ABC Legal keeps each agent's configuration files in a git repository alongside the company's software.